**Q: New to this. I want to see where my site visitors come from and which searches I show up for. Does the OG Ads Manager plugin for Claude help with that?**

The part you want is analytics-search, a component of OG Ads Manager that covers Google Analytics 4 and Google Search Console with Opus Growth. According to the plugin's Claude marketplace listing, it includes traffic and key events broken down by channel, source and landing page, which addresses where visitors come from. For the searches you appear in, it covers organic queries and pages. Index status and sitemaps are listed too. The listing says data reads run without the preview step that changes require.